Where is the money going when a Claude app with a messy prompt runs expensive? Reading the prompt cannot answer that. A review of the text turns up flaws, yet those flaws may have little to do with the bill. One dated prompt opener looked like an obvious saving on review, and cleaning it saved nothing when tested. Only measured runs put a cost on a defect. The review that lists the defects is the prompt audit, and its output is a list of problems rather than a cost finding.